Compare two messages sent to `claude-opus-5-6` through the Claude API. "Write a short story about a lighthouse" is creative, so Claude answers it without code, as it does for factual questions, conversation and simple translations. "Simulate a queue at a ticket counter and chart the waiting times" involves simulation and visualization. Requests of that sort, together with data analysis, file parsing and algorithm execution, lead Claude to use the code execution tool when the request includes it.